Should a spreadsheet-formula assistant try the smaller Claude models at low effort after a stronger tier just failed its eval at low effort? The developer hopes a cheaper model might get lucky.

An eval-driven cost search on the Claude API skips those runs. When a tier fails the quality floor (the minimum acceptable score) at some effort level, every lower tier is presumed to fail at that effort too. This is the tier-monotonicity assumption. The next move is rightward, to higher effort on the same tier.

Limits apply once some cell has passed and become the incumbent with cost c*. Step only into cells projected under c*, and go no more than one or two effort notches right, because quality is too weakly monotone in effort to chase further. A fail inside the noise bar of the floor is re-tested before any step.